**How many different ways does Claude Code have to work on more than one thing at once? I keep seeing different names and can't tell if they're all the same feature.**

They are five separate approaches: subagents, agent view, agent teams, dynamic workflows, and projects. Two things set them apart. The first is how involved you stay, which ranges from steering each conversation yourself to letting Claude coordinate a whole group of workers. The second is location, meaning whether the work happens on your own machine or in the cloud. Their maturity varies as well. Agent view is a research preview, agent teams are experimental and off by default, and projects are in public beta on the Pro, Max, Ultra, Team, and Enterprise plans.